**Seeing a choice before picking it, and reviewing your answers, in Claude Code for VS Code**

Highlighting a choice when Claude asks a question in the VS Code chat panel brings up that choice's mockup or snippet, placed next to or below the list of options. These are option previews on question cards. Once you have answered, the conversation records what was asked and what you selected in a Questions row. The extension gained both on September 30, 2026, in Claude Code 2.1.286.